Task 5, named Report Assembly, is the final assembly step of the initiating-coverage skill, which sits in the equity-research vertical plugin of Anthropic's financial-services GitHub repository (anthropics/financial-services). Its stated purpose is to "Write and assemble the comprehensive final DOCX report." The step draws together the work products of Tasks 1 through 4 into one equity research report. Its instructions are kept in the reference file `task5-report-assembly.md`.